`CanControlCamera()` is the check that a Zoom Meeting SDK app runs on an `IMeetingCameraHelper` before moving a remote participant's camera. When it returns false, the app has no control yet. It then calls `RequestControlRemoteCamera()` and waits for a callback confirming that permission was granted. If that request returns anything other than `SDKERR_SUCCESS`, it failed, possibly because the user has no PTZ (Pan-Tilt-Zoom) camera. The Zoom plugin's Windows Meeting SDK guide gives this code:

```cpp
if (!cameraHelper->CanControlCamera()) {
    // Need to request control first
    SDKError err = cameraHelper->RequestControlRemoteCamera();
    if (err != SDKERR_SUCCESS) {
        // Request failed - user may not have PTZ camera
    }
    // Wait for callback to confirm permission granted
    return;
}
```